Nadia maintains a build pipeline and keeps pasting failure messages into her terminal so Claude can investigate. She wants those messages to arrive without her.

Claude Code channels fit this need. A channel is an MCP server that pushes outside events into a Claude Code session. Channels are in research preview, and Team and Enterprise organizations must explicitly enable them. Her server pushes an event by emitting the `notifications/claude/channel` notification, which takes two params. The first, `content`, is a string holding the event body. The second, `meta`, is optional and has the type `Record<string, string>`, so its values are strings. In TypeScript, with `mcp` as her `Server` instance from `@modelcontextprotocol/sdk`, the smallest event carries only a body:

```ts
await mcp.notification({
  method: 'notifications/claude/channel',
  params: {
    content: 'build failed on main: https://ci.example.com/run/1234',
  },
})
```

When she wants labels such as severity attached, she adds `meta` next to `content`.